Split Mode is the Zoom RTMS connection mode that the Zoom plugin's RTMS reference in anthropics/knowledge-work-plugins recommends. In Split Mode, each media type (audio, video, transcript and screen share) gets its own dedicated WebSocket, alongside the signaling WebSocket that handles authentication and control. The listed advantages are independent reconnection per media type, better reliability and fault isolation.